Issue triage times for Model Context Protocol (MCP) SDKs are determined per SDK by its tier, which appears in the SDK list. Issues are also where contribution to an SDK or tool begins: anything bigger than a small bug fix needs agreement on the approach, reached in the issue, ahead of coding. A contributor may open a fresh issue for this or take an existing one, found under the labels `help wanted` and `good first issue`.